**The path of one configuration through a Claude latency sweep**

Follow a single row through a measured latency search, where many speed changes to a Claude API workload are weighed on an eval. The row is a *configuration*: one model, one effort level, one thinking setting.

**Admission.** Its model belongs to the current generation and the account can call it. (An older model gets in only if the project runs one now or the user asks.) Its effort level and its thinking setting, one of on, off or up-front thinking off, are ones this model accepts according to the current Models Overview, Effort Parameter and Thinking documentation.

**Pricing.** After the baseline (the current setup) has run, the row receives about twenty requests spread over the task types. They confirm that the API accepts it and supply tokens and seconds; nothing else is read from them.

**The quick first pass.** It runs on a stratified subset of tasks, large enough for the chosen percentile, with the hardest tasks kept. If the pass is overfull, the row may be put off for being among the highest in measured cost and seconds per task, though never for its list price, and not if it holds its model's default settings.

**The cut.** Three results end its path:

- Quality under the bar by more than the margin in the decision rules.
- Slower than another row by more than the noise, with no better quality and no lower cost.
- Cost above the per-task limit by more than the noise, which earns the mark "above your cost limit".

**The full eval.** Having survived, it is carried forward if it is the best within the cost limit, the best at no more than today's cost, or tied with either.